A filler value sent just to complete a create request can't be taken back to empty on a Claude API user profile, the record for one end customer. If you lack the customer's onboarding date, for instance, leave `onboarded_at` out of the request instead of making something up. The only correction available for a value already sent is to replace it with a different one, since clearing isn't possible for values in `external_user_details`.